**Q: If my process executes custom tools for a Claude Managed Agents session, do I have to host a public webhook for the agent to call?**

No. Handling custom tools host-side exposes no public endpoint. Your orchestrator, the process that reads the session's events, already holds an SSE (server-sent events) stream open using your Anthropic API key. The `agent.custom_tool_use` event arrives over that existing stream. After running the call, the orchestrator sends `user.custom_tool_result` back through `events.send()` under the same key.

Both directions travel over connections that your process makes with its Anthropic API key. The orchestrator is a client and does not act as a server, so nothing unauthenticated is listening on your side.